**Letting Claude reach an agency's own systems**

An agency that wants Claude Desktop or another Claude product to work with its ticketing tool or internal search service needs that service to run an MCP server. MCP, the Model Context Protocol, is the standard through which a service publishes tools for Claude to call, and the service may belong to the agency or to a vendor. A tenant administrator or organization owner enters the server a single time and picks the products that receive it. Claude for Government calls this link a connector.